`anthropic_workspace_service_account` links a service account to a workspace in the Anthropic Terraform provider, and it is one of five resources that let GitHub Actions workflows use the Claude API with no stored credential:

```hcl
resource "anthropic_workspace_service_account" "ci" {
  workspace_id       = anthropic_workspace.research.id
  service_account_id = anthropic_service_account.ci.id
  workspace_role     = "workspace_developer"
}
```

It references an `anthropic_workspace` and an `anthropic_service_account`. The other two are an `anthropic_federation_issuer`, with `issuer_url = "https://token.actions.githubusercontent.com"` and signing keys from OIDC discovery, and an `anthropic_federation_rule` that lets workflows act as the account.